A controller inherits a forecasting workbook from a colleague who has moved to another team. One block of cells looks wrong, and she is not sure whether assets still equal liabilities plus equity across the model.

She can use `audit-xls`, a component of the Pitch Agent plugin on the Claude marketplace. Its listing says that it audits a spreadsheet for formula accuracy, errors and common mistakes. The audit has three possible scopes: a selected range, a single sheet, or the entire model. It also includes financial-model integrity checks, among them balance sheet balance (the listing writes "BS balance"), which is the test she is worried about. She could first select the suspicious block and audit only that range, then widen the scope to the entire model for the question about the balance sheet.